`The organization that sent this request is not allowed from this sandbox.` begins a 403 error that the Claude API returns to code in a `limited` Claude Managed Agents sandbox (beta, header `managed-agents-2026-04-01`). It applies to vault and vault credential requests, and it means the request failed because another organization owns the API key. Moving the call out of the sandbox is the fix.